# Two ways for a Claude Code mod to call a model

Every hook in a Claude Code mod receives the mods API as its first argument, `$`. The `$.model` namespace in that JavaScript API lets the mod send requests of its own to a model, which suits small jobs such as classifying or summarizing text. Two methods differ in how much of the session travels with the request.

`$.model.complete` sends the mod's prompt alone. Take the plain case, a text `prompt` with neither the `tools` option nor the `from` option. The request goes to whichever `model` the mod names. Its system prompt opens with a short attribution block that Claude Code adds, and the mod's `system` text follows when there is one. The message list holds a single user message, the `prompt`. No tools are attached, and CLAUDE.md and other project context stay out.

`$.model.fork({ prompt })` sends the current conversation with the mod's prompt placed at the end. The model and the system prompt are the session's own. The messages are the conversation so far, followed by `prompt` as a user message. CLAUDE.md and the rest of the project context are present just as they were in the conversation's last request. Claude's tools appear in the request as well, although the model can't call them.

A mod that labels one line of text needs nothing from the conversation, so `complete` fits. A mod that summarizes what the user and Claude have been doing needs the history, so `fork` fits.

Neither method brings separate credentials. Both run on the session's credentials, which means the calls bill to the user's plan, API key, or cloud provider.